**Store deleted, sandbox changed: the local file prevails**

The conflict row "Deleted / Changed" is the one case among the three where the sandbox's copy wins. It applies in Claude Managed Agents self-hosted sandboxes (beta) to a memory store attached with `access: "read_write"`, when a memory was deleted in the store and its file was modified in the sandbox since the previous sync. At the next sync, the worker that uploads the agent's changes creates the memory again from that file. The deletion in the store is undone.